A renewal date is usually extracted once, when a contract is reviewed, and then needs to live somewhere that raises an alarm before the cancellation window shuts. In Anthropic's claude-for-legal repository, that job goes to renewal-tracker, a skill in the commercial-legal plugin. A user who asks "did we miss a cancellation window" or "what's renewing soon" is answered from a maintained renewal register. Scheduled runs are supported too, and the saas-msa-review skill passes records to it as handoffs.